**Q: I'm getting a 400 when I turn a disabled Claude API key back on. I thought limit errors only happened when creating keys, so it must be my request, yes?**

Not necessarily. The Enable API Key endpoint (`POST /v1/organizations/api_keys/{api_key_id}/enable`, beta organization API) has two error codes of its own that arrive with HTTP status 400, and both have an API key limit in their name:

- `org_api_key_limit_exceeded`
- `workspace_api_key_limit_exceeded`

To see whether you hit one of them, look at `error.details.error_code` in the response body, which is where the code appears. The status is the same for both, so only that field distinguishes them. If neither code is present, keep in mind that the endpoint can also return the Claude API's general HTTP errors.